**`model_binding_mismatch`**

`model_binding_mismatch` is the reason the Claude API gives when it drops a replayed `thinking` block because the current model cannot read it, as when Claude Opus 5 receives Claude Fable 5.1's blocks. With the beta header on, each dropped block is reported in this form:

```
{"type": "thinking_dropped", "reason": "model_binding_mismatch", "path": ...}
```

As of 2026-09-03 the request returns 200 whether `prefix_mismatch_behavior` (the setting for handling edited history) is `"error"` or `"drop_block"`. No diagnosis header is sent, since that header belongs to the prefix check, which detects history edits.